To find out whether a machine running the Zoom Windows Meeting SDK can reach Zoom, the Zoom plugin's guide tests name lookup and HTTPS separately. DNS resolution is checked by running `ping zoom.us` and `ping us01web.zoom.us`, and HTTPS by running `curl https://zoom.us` and `curl https://us01web.zoom.us`. Where a proxy is needed, its settings belong beside the web domain in the initialization struct, `InitParam`, where the guide leaves a commented placeholder:

```cpp
InitParam initParam;
initParam.strWebDomain = L"https://zoom.us";
// Add proxy settings if needed
// initParam.proxy = ...; 
```